**Troubleshooting three Claude API surprises**

The explanations below come from the evaluation data of the Claude Cookbook guide "Retrieval augmented generation", published July 2, 2024, and reflect the Claude API at that time.

**Symptom: `ANTHROPIC_API_KEY` is set, but the application reaches Claude through Amazon Bedrock and cannot authenticate.**

Cause: that key belongs to the standard Claude API and is not how Bedrock authenticates callers. Bedrock needs AWS credentials.

Fix: pass AWS credentials directly, or let AWS credential providers supply them.

**Symptom: a streamed response contains an `overloaded_error` event.**

Cause: this event may be sent during periods of high usage. It is the streaming counterpart of HTTP error code 529, which is what a non-streaming request would see for the same condition.

Fix: treat the event and the 529 code as one situation in your error handling, and check for the event wherever you stream.

**Symptom: the response ends with a `stop_reason` of `tool_use`, and the user has no final answer yet.**

Cause: nothing has failed. The `stop_reason` value `tool_use` signals that Claude has chosen to use a tool and has put together a request for it. The conversation is waiting on the application.

Fix: complete three steps in order.

1. Extract the tool's name and its input from Claude's request.
2. Execute the tool code on the client side.
3. Return the outcome to Claude in a `tool_result` content block.